The Claude Academy course "Claude with Google Cloud's Vertex AI" contains 9 quizzes. Each of its eight modules ends with one, and the ninth is the final assessment quiz. Quiz 1, the quiz on accessing Claude with the API, is listed at 5 minutes. The last item in the course outline is a completion badge.